# Troubleshooting: a Claude Approvals classifier shows no answer

This entry covers classifiers in Claude Approvals (public beta, Team and Enterprise plans). A classifier answers a question about a pull request, and rules in `.claude/approvals.yml` name it.

**First, confirm the test was set up correctly.** A newly merged definition and rule need five minutes before you test them. The test pull request must not be a draft, and it must change a file that the rule's `paths` patterns match. Two places can hold the classifier's line: **Classifier results** in Claude's comment, and **Advisory classifiers (not counted toward this verdict)** in the Claude Approvals check's summary.

**Symptom: the line reads "no result recorded yet".** Every line starts that way. A run may need as long as 10 minutes, and more when the classifier's `def.yml` sets a longer time limit. Under an enforced rule, the end of the run leaves the line unchanged. The answer appears when Approvals next evaluates the pull request, which happens, for example, on an approval or a request for changes. Let the time limit expire, then ask someone to do one of those two things. A finished line looks like "`repo/change_risk`: reported `low` (advisory)".

**Symptom: there is no line for the classifier.** Inspect the rule that names it. The rule needs a `verdict`, and its `paths` have to match the file that you changed.

**Related: a run ended without answering.** A rule's condition can read that outcome with `= error` or `= incomplete`, for example:

```yaml
if: "repo/change_risk = error"
```